**Q: Someone is in two synced groups that point to different organizations in Claude for Government. Does the most specific rule win?**

Position in the list decides the outcome, and specificity plays no part. In Claude for Government, both sign-in rules (run at each sign-in) and provisioning rules (run when your directory creates or updates someone over SCIM) are ordered lists. Evaluation goes from the top down, and the first rule that matches places the person. For your user, the provisioning rule for whichever group sits higher in the list wins.

You also can't stack duplicates: a given condition can have only one sign-in rule, and a given group can have only one provisioning rule. Reordering provisioning rules can move users who are already placed, so check before changing the order.